**"Enable Remote Control for all sessions" in VS Code**

"Enable Remote Control for all sessions" is a Settings toggle for Claude Code in VS Code. It was added in Claude Code 2.1.203, released on July 7, 2026, as a VS Code change. As its label says, the toggle enables Remote Control across all sessions.